`activity_types[]` selects activities by type in the Activity Feed of Anthropic's Compliance API, while `actor_ids[]` selects by actor and `organization_ids[]` by organization. Each is written once per value. A request using `organization_ids[]` omits activities that belong to an account; an organization's sign-ins and sign-outs are read with a key restricted to that organization.

```bash
curl --fail-with-body -sS -G \
  "https://api.anthropic.com/v1/compliance/activities" \
  --data-urlencode "activity_types[]=claude_chat_created" \
  --data-urlencode "activity_types[]=claude_file_uploaded" \
  -H "x-api-key: $ANTHROPIC_COMPLIANCE_ACCESS_KEY" \
  -H "anthropic-version: 2026-10-21"
```